An effort level in the Claude API sets how many tokens Claude spends on a response, but actual use at that level varies between runs. In Anthropic's three-run sweep on Claude Opus 5.5, one run at `high` used less thinking than any run at `medium`: the `high` range was 19–116 thinking tokens and the `medium` range was 77–97. Levels should be compared over many prompts, using averages.